**Q: If I start with a simple agent workflow and requirements grow later, will I have to rebuild everything?**

Anthropic says you won't need complete rewrites, because the sequential, parallel and evaluator-optimizer patterns are modular. Its article "Common workflow patterns for AI agents—and when to use them" (March 5, 2026) describes the three patterns as giving clear upgrade paths as requirements change. A sequential workflow, which runs steps in a fixed order, can take on parallel processing at its bottleneck stages. An agentic approach can add evaluation when quality standards tighten.